The finance lead at a web agency spots a gap in the monthly report. An unattended agent that takes one written ticket and delivers a finished change uses noticeably fewer tokens than the live assistant developers chat with, although both run Claude Opus 4.8 on similar tickets. She asks an engineer to hunt for a leak.

The gap can be ordinary model behavior. The ticket agent is autonomous and asynchronous, with a single user turn. The chat assistant is interactive and synchronous, with many user turns. Claude Opus 4.8 tends to use more tokens in the interactive setting, primarily because it reasons more after user turns, and a chat contains plenty of them.

To narrow the difference, the agency can cut the number of human interactions the assistant requires, for instance by adding an auto mode and collecting a full task description at the start.